Ploy is an AI marketing platform with a Claude marketplace plugin that, according to its listing, supports both lead finding and marketing workflows. For leads, users review two things: identified website visitors and form submissions. For workflows, users run marketing processes that draw on their connected tools and their business data. The plugin's tool list includes `ploy_visitors` and `ploy_form_submissions`.